`weekly-report` is a skill file stored at `agent-decomposition/.claude/skills/weekly-report/SKILL.md` in Anthropic's GitHub repository anthropics/cwc-workshops. It is part of StockPilot, the materials for Workshop W5 at Code with Claude 2026. In that workshop, an inventory-management agent for an outdoor-gear retailer, running on simulated inventory data, is decomposed using Skills, code execution and one subagent. The materials carry the notice "Workshop materials. Not maintained and not accepting contributions."